If another party manages the DNS records for a private Model Context Protocol (MCP) server, or it sits in a range other than `10.0.0.0/8`, `172.16.0.0/12`, or `192.168.0.0/16`, self-hosted Claude Managed Agents should reach it by IP address. Confirm two things first: the MCP server's certificate covers the address, and every other allowed MCP server is trusted, because each can redirect requests there. Then place the address in `mcp.allowed_hostnames`, apply the change, and use it in the agent's URL for that server.